**Q: The Claude Code model-blocking setting is Enterprise only, correct?**

No, Anthropic's changelog lists more than that. The entry titled "Admins can block specific models in Claude Code" names three account types: Team, Enterprise and API. Its department label is "IT and admins", so it is aimed at the people who manage Claude Code settings for an organization. The feature it announces is the `deniedModels` managed setting, which lets admins block specific models in Claude Code even when the `availableModels` setting, the list of available models, allows them.